Wen is building a scheduling helper on the Claude API and worries that her tools look too humble. One fetches the current time and another adds time to a date. She assumes that hard questions will each need a large, clever tool of their own.

They often will not. In an agent, where Claude receives a goal and tools and chooses how to use them, the real power lies in combining simple tools in unexpected ways. Claude can chain tools, calling one after another, to handle surprisingly complex requests.

Wen's two small tools show how. Neither `get_current_datetime` nor `add_duration_to_datetime` answers "What day of the week is it in 11 days?" alone. Claude calls the first and then the second, and the chain produces the answer. Wen supplies the pieces and relies on Claude to combine them.